**`medium` or `high`: the default changes after Claude Opus 5**

A request moved from Claude Opus 5 to Claude Opus 5.5 or Opus 5.6 with only the model name changed runs one setting differently: Opus 5 defaults to `high` effort, while Opus 5.5, Opus 5.6 and Sonnet 5.6 default to `medium`. To keep the earlier level, state it explicitly through `output_config.effort`. That field is the depth control on the three newer models, where thinking can be neither budgeted nor disabled.

```json
{
  "model": "claude-opus-5-6",
  "max_tokens": 16000,
  "output_config": {"effort": "high"},
  "messages": [{"role": "user", "content": "Hello"}]
}
```